**Starting our history in 2027 to avoid the gaps**

*If I only load 2027 dates from the Claude Enterprise Analytics API, are the Cowork connector numbers finally complete?*

Some can still be low, whatever the date. In connector usage, `distinct_session_connector_used_count` can miss many cloud sessions, which are Cowork sessions run in Anthropic-managed environments. That holds in both `cowork_metrics` and `chat_cowork_unified_metrics.sessions`.

Three more numbers depend on your organization's setup: `distinct_connectors_used_count`, `distinct_user_count`, and `unclassified_call_count`. They can be low if you use customer-managed encryption keys, and likewise under some other data-handling restrictions. Ask your Anthropic account team whether such a restriction applies to your organization before you treat those three as complete.